**Q: I want a custom error for my MCP server. Can I grab any free number between `-32000` and `-32099`?**

No. The 2026-07-28 revision of the Model Context Protocol (MCP) specification defined an error code allocation policy that partitions that JSON-RPC server-error range into two parts. Codes `-32000` to `-32019` are legacy: existing SDK usage is grandfathered, but no new codes are allowed there. Codes `-32020` to `-32099` are reserved for the MCP specification itself. A brand-new custom code fits neither part, since the first is closed to additions and the second belongs to the specification.